`broker.place_order` is a template schema in Anthropic's launch-your-agent Claude Code skill, marked as mock or paper only; real execution is always a gated later version. It requires `ticker`, `side` (buy or sell), `quantity` and `order_type` (market or limit). The optional fields are `limit_price` and `time_in_force`, which is day or gtc and defaults to day.

```jsonc
{"type":"object","required":["ticker","side","quantity","order_type"],"properties":{
  "ticker":{"type":"string"},
  "side":{"type":"string","enum":["buy","sell"]},
  "quantity":{"type":"number"},
  "order_type":{"type":"string","enum":["market","limit"]},
  "limit_price":{"type":"number"},
  "time_in_force":{"type":"string","enum":["day","gtc"],"default":"day"}}}
```